**The law-student flashcards skill drills rules and does not teach them**

The flashcards skill in the law-student plugin of Anthropic's claude-for-legal repository says that it does not teach the rule. Cards exist for drilling what the student has already studied. If a card is consistently wrong, the skill treats the problem as upstream of the card and points to two remedies: use `/law-student:socratic-drill`, the plugin's Socratic questioning skill, or re-read the material the card came from.